**Receiving files from Claude in storage that only accepts multipart**

Some storage services accept uploads only as `multipart/form-data`. A Claude connector backed by such storage can still receive users' files through the experimental `io.modelcontextprotocol/files` extension. The server's upload target should omit any `Content-Type` header and set `method` to `"POST"`. Authorization details and the staging location may travel in form fields instead of in the upload URL. The piece of the extension that makes this work is the target's `form` field.